`effort` is the parameter that steers how deep the thinking of Claude Haiku 5.5 goes. It works together with adaptive thinking, the default mode in which Claude Haiku 5.5 determines when and how much to think. On the Claude API, the default value of `effort` for `claude-haiku-5-5` is `medium`. Thinking effort is also one of three things that actual latency depends on, alongside prompt length and output length.